Netomi's stream-based agentic system follows a customer's digital experience as it unfolds and adapts it in real time, according to Netomi President Justin Wexler. He contrasts it with turn-based AI such as a chatbot, which waits for a question, tries to complete a task, and starts the conversation as though the customer's earlier browsing never happened. Wexler sums up the distinction this way: "Turn-based AI is task-oriented. Stream-based AI is scene-aware."